Users of a home-renovation planning assistant often chat in the morning, go to the hardware store, and return in the afternoon. The developer has been sending only new messages each turn, and the afternoon requests come back as 404 errors.

The assistant uses message threads, a beta Messages API feature (`thread` parameter, header `message-threads-2026-08-12`) that keeps a conversation on the server briefly. A thread's contents are deleted no more than 1 hour after the thread's last use, so the morning thread is gone after a break of several hours. One hour is an upper bound on retention.

When the API can no longer continue a thread, a continue request returns a 404 with the code `thread_not_found`. The fix is to replay: send the full conversation, including the new messages, with `system` and `tools` in a new create request.

```json
"thread": {"type": "create"}
```